Internal research at Anthropic, cited in the company's 2026 Agentic Coding Trends Report, found a specific productivity pattern. Engineers reported a net decrease in time spent per task category and a much larger net increase in output volume. The report says this suggests that AI raises productivity primarily through greater output, such as more features shipped, more bugs fixed and more experiments run, rather than simply by doing the same work faster.